"Not eligible" is the HIPAA status for every sub-feature of Claude Managed Agents. No part of the product is carved out from that status, so checking one sub-feature gives the same answer as checking another. Among the sub-features covered is the beta capability that lets an agent keep preferences, conventions and domain context between sessions, known as memory stores.